**Writing the branch logic for an async tool loop. A response has a `server_tool_use` block with no result and isn't paused. What are my cases?**

Two cases remain in the Claude Messages API once `pause_turn` is excluded, and they apply to an unfinished `mcp_tool_use` block as well.

With `stop_reason` `tool_use`, reply to the response's `tool_use` blocks in a single `user` message. A call's first result can be a running result, which reports it as still working, and late results for earlier async calls can share the message. Don't hold a wait call (a call to the wait tool) here. The message can contain only `tool_result` blocks while the server call is unfinished.

With any other value, such as `max_tokens`, leave the response out of `messages`.